A high-school history teacher on Claude Free rates Claude's answers regularly and asks a colleague whether those ratings go anywhere or simply vanish. They do get used. When someone on a consumer plan such as Claude Free, Pro or Max sends feedback with the thumbs up/down button, Anthropic may use it for four purposes, as permitted under applicable laws: analyzing how effective its Services are, conducting research, studying user behavior, and training its AI models. Model training is therefore one possible outcome of a rating. Before using the feedback, Anthropic de-links it from her user ID, such as her email address, and it does not combine it with her other conversations with Claude.